Two blanks remain in a design document at an amateur sports league's software vendor: "freshness" and "history." The team is building a usage page from events in its Claude organization and must tell stakeholders how current the page can be and how far back it can reach.

The Compliance API's Activity Feed supplies both numbers. An activity becomes queryable within 1 minute of occurring, and it is retained for 6 years. Freshness carries one exception: Security posture activities can take longer than 1 minute to become queryable, so the page shouldn't promise a one-minute delay for those.

The history figure needs a footnote too. Recording begins when the Compliance API is first enabled for the organization, and earlier activity isn't backfilled, apart from Access Transparency events for organizations enrolled in Access Transparency. Any record wanted beyond 6 years has to live in a copy that the team keeps itself.